Vercel Sandbox is one of the Vercel primitives that Vercel's Claude Marketplace listing says can be plugged in to Claude. Its role concerns code that Claude has generated. In the listing's words, Vercel Sandbox "gives you the confidence to run Claude-generated code quickly and securely."